**I set the base URL for our self-hosted Claude Managed Agents server yesterday, closed the window, and opened a fresh one today. Does `ant` remember it? I'd also like to bring up some containers here.**

A new terminal needs the export again. Use exactly the URL that you passed to `cma-server-admin login`:

```bash
export ANTHROPIC_BASE_URL=https://cma.example.com
```

Treat that window as dedicated to the server, and start your containers somewhere else. `docker compose` reads `ANTHROPIC_BASE_URL` too, and so does Claude Code, so neither should run in the terminal where you set it.

Skipping the export carries a risk. Without the variable, the `ant` CLI can send a request to `api.anthropic.com`, including any secrets in it, even if the `cma-server` profile is passed or active.